**Q: If I choose quick start in ip-legal, the settings it didn't ask me about are labeled as defaults, correct?**

Correct. On the quick start path, the cold-start-interview skill of the claude-for-legal ip-legal plugin has Claude ask only two parts of the interview: Part 0 (role, practice setting, integrations) and Part 1 (practice-area mix). Claude then writes the config with `[DEFAULT]` markers on everything else. Its closing message says that you can start using the commands, and that when a skill's output feels off, that is usually a default you should tune, and the skill will tell you which one. To do the whole interview at any time, run:

```
/ip-legal:cold-start-interview --redo
```